**`claude -p` in an eval loop**

`claude -p` runs Claude Code non-interactively, and the example eval loop in Claude Academy's AI-native SDLC playbook calls it once per eval file (`$eval`). `jq` reads the prompt, `--allowedTools` lists the allowed tools, and the JSON output goes to `/tmp/result.json`. The `check.sh` script then grades the run, and failures are counted in `failed`.

```bash
( cd /tmp/run
  claude -p "$(jq -r '.prompt' $eval)" \
    --allowedTools "Read,Edit,Bash(make test)" \
    --output-format json > /tmp/result.json
  /tmp/evals/check.sh "$eval" /tmp/result.json ) || failed=$((failed + 1))
```